Terminating a session from Claude's Active sessions list (Settings > Account) means that the device has to log in again before it can access the Claude account. Claude Code is the exception: it stays logged in on that device. An Apple Watch also behaves differently, since it signs in again by itself when it is near the user's iPhone.